**Free plan here. How do I invite a friend by email to my Claude Docs doc?**

You can't send invitations from a Free plan. What you can do is open the doc, click "Share," and turn on "Anyone with the link," an option that Free, Pro, Max, and Ultra plans all have. Bear in mind that people who use the link can only view the doc. Inviting someone by email is available on Pro, Max, and Ultra plans, so among these four plans Free is the only one limited to link sharing.